`MEDIA_DATA_TYPE` values in Zoom RTMS are combined with bitwise OR, according to the RTMS data types reference in the Zoom plugin for Claude (anthropics/knowledge-work-plugins). The flags involved in its common combinations are `AUDIO` (1), `VIDEO` (2), `TRANSCRIPT` (8) and `ALL` (32):

```
Audio + Transcript:  1 | 8 = 9
Audio + Video:       1 | 2 = 3
All media:           32
```

The last case needs no OR, since `ALL` is a single flag with the value `32`.